For a live artifact (a web page that Claude saves) to use someone's camera or microphone in a third-party (3P) deployment of Claude Desktop, an administrator has to switch the capability on, because the default is off. The artifact then asks each person for access, and whatever it captures can be saved or sent to Claude. Windows users need an app restart before the camera works. The setting, added in v20.3155.1 on 2026-12-24, is `artifactsDeviceAccessEnabled`, set to `true`.